**Q: Parent owner vs parent admin at admin.claude.com: what's the difference?**

The difference is who can hand out roles. Claude's centralized management, in beta on Enterprise plans, adds two roles for running the console of the parent organization, the level that represents your company.

A parent organization owner can do everything at the parent level, including deciding who holds the owner and admin roles. Every parent organization needs at least one owner. A parent organization admin can do everything at the parent level except choose owners and admins.

Both roles are assigned on the Admin roles page of the console. They are separate from permissions in child organizations, the individual Claude organizations under the parent.